A scientist first plans how to collaborate with AI in "Lay the groundwork," then supplies background in "Give AI the context and goals it needs." Next comes "Build good habits for working with AI," followed by handing over whole workflows in "Learn to work agentically." The path continues with "Find the edge of Claude's evolving capabilities" and ends with "Set benchmarks for the progress that matters to you." These six sections make up the Claude Academy course AI Fluency for Scientists (beta).